A research technician jots a participant's readings on a study worksheet during a visit. Afterwards he wonders whether that sheet counts as an official record and what it must show.

It is a source document, as the clinical-trial-protocol skill in Anthropic's anthropics/healthcare repository defines the term for protocol Section 10.9: an original record of clinical findings, observations or activities. The skill's examples are medical records, progress notes, lab reports, imaging reports, ECG printouts, device interrogation reports and study-specific worksheets.

The skill requires such documents to be:

- contemporaneous, meaning recorded at the time of the event;
- original, meaning the first recording of the information;
- accurate and complete;
- legible;
- attributable, meaning signed and dated by the person performing or recording the procedure;
- traceable to the participant, with the subject ID included.

The technician's worksheet therefore needs his signature, the date and the subject ID.